Thinking titles do not share the HIPAA status of turning off thinking on Claude Platform. Turning off thinking, which has Claude reply on the Messages API with no reasoning first, is HIPAA eligible, while thinking titles are not. The platform enforces the difference at request time. When a HIPAA-enabled organization sends the beta header `thinking-display-titles-2026-12-01`, the API responds with a 400 error instead of serving the request.